The host `api.devexpress.com` is the address that one part of DevExpress's WinForms plugin for Claude connects to. Anyone checking what the Dx Winforms plugin reaches out to will find that address on its marketplace listing, among the included items. The item that makes this connection, listed separately from the WinForms skills, is called Dxdocs.